**Tutorial: a prompt and harness that handle three kinds of ending**

This exercise designs a Claude API request that reviews configuration files while spending few visible output tokens. A response can finish normally, exit early, or be truncated, and each case needs its own handling.

**1. Fix the shape of a normal answer.** Visible responses get shorter when the prompt spells out the exact output format, ideally with an example:

```text
Review the configuration file below.
Reply with one line per problem, in the form
KEY | PROBLEM | FIX
Example:
timeout | value is negative | use a positive number of seconds
If the file is unreadable or is not a configuration file,
output <CANNOT_REVIEW> and nothing else.
```

**2. Give the model a way out.** The last instruction introduces a sentinel, a marker string that Claude emits when it cannot proceed. Register `<CANNOT_REVIEW>` as a stop sequence on the request. Generation then halts at the marker, and no output tokens go to a paragraph about why the review was impossible. The exit is content-aware: it fires because of what the model concluded about the input, whatever the length of the response so far.

**3. Recognize a truncated response.** If a response carries `stop_reason: "max_tokens"`, it hit the request's `max_tokens` limit and was cut off before it finished. Count it as a failed attempt. Do not send the request again with the same cap.

The harness therefore has three branches: parse the lines of a completed review, set aside files that triggered the early exit, and log a failure for every truncated response.